**I'm new to this. A teammate told me the Onfire connector in Claude only deals with individual contacts and has nothing about companies or communities. Is that true?**

Your teammate is mistaken. The Onfire connector for Claude lists tools for company information, buyer intent and community activity as well. The company tools are `get_company_headcount`, `search_offices` and `query_company_filings`. Intent is covered by `query_intent_signals`. Two tools deal with community messages: `community_messages_sentiment` and `search_community_messages`. Onfire's marketplace listing names analyzing community sentiment and intent as one of the connector's uses, and Onfire says its proprietary external data includes community and event activity along with real-time buying signals.